A three-day hackathon at a sports apparel brand left dozens of throwaway claude.ai projects behind. The organizer wants the winning teams' conversations and uploads saved to a shared drive and the rest removed, and a developer would rather script it than chase every participant.

On Claude Enterprise, the Compliance API handles both parts. It reads chat content, files, and project attachments, and it deletes chats, files, and projects on demand. The script can fetch what is worth keeping and then delete the leftovers.

These operations require a Compliance Access Key carrying the relevant scope; an Admin API key doesn't cover them. The content endpoints serve Claude Enterprise data only. Requests go to `https://api.anthropic.com` under `/v1/compliance/*`, with the key in `x-api-key` and `anthropic-version` set to an available version such as `2026-10-21`.